**Rolling out new tool wording to Claude conversations**

A team that has improved the description of its `search_database` tool must decide what happens to conversations already in progress. The default rule on the Claude API is to let those conversations keep the text they began with and to ship the new wording only in conversations that start afterward. The reason is that there is otherwise no block able to give an existing tool name a different definition. One beta lifts this restriction: `inline-tools-2026-09-15`, under which a `tool_addition` block can carry a replacement `tool_definition`.